A developer maintains a tutoring bot for chess players on Amazon Bedrock. She points it at Claude Opus 5.6, and Bedrock refuses every request, even though she passes the full inference profile ID `global.anthropic.claude-opus-5-6`. Her account has never had the storing of prompts and responses switched on.

The refusal follows from the model's data retention requirement. Amazon Bedrock rejects requests to Claude Opus 5.6 when two things are both true: data retention is turned off, and the account hasn't been confirmed for zero data retention by Anthropic or AWS.

To get the bot working, she turns on 30-day retention. She opens AWS's Anthropic model cards page, picks the card for Claude Opus 5.6, and follows the instructions there:

```text
https://docs.aws.amazon.com/bedrock/latest/userguide/model-cards-anthropic.html
```

With retention on, her prompts and the model's responses are retained.